**Team's split: half want to read raw events, half want the SDK to hand over a finished object. Do both work for resumable calls?**

Both approaches work. Resumable Messages (beta) requests should be streamed either way, like other long requests to the Claude API, and the choice is only about how you obtain the response.

If you read raw stream events, build the response yourself and leave out of `content` any block that closes with `incomplete: true`. Such a block is unfinished.

If you use the SDK, read the final message, which has the same fields as a response without streaming. In Python, inside the `with client.beta.messages.stream(...) as stream:` block, that is:

```python
response = stream.get_final_message()
```

The paused message then exposes `content`, `incomplete_content` and `stop_details` directly.